Raj, an engineering manager, has finished answering Claude's questions about his team's plugin, and the plugin now names Asana as the project tool. He asks how the plugin will actually reach Asana.

Phase 4 of the cowork-plugin-customizer skill (Anthropic's knowledge-work-plugins repository), called "Search for Useful MCPs," begins after the customization items are resolved. It connects MCPs for any tools that were identified or changed. For each tool, Claude takes three steps. First it searches the registry, using category keywords from `references/mcp-servers.md` or the specific tool name if already known:

```
search_mcp_registry(keywords=[...])
```

If the tool is unconnected, Claude suggests it, and the user completes auth:

```
suggest_connectors(directoryUuids=["chosen-uuid"])
```

Last, Claude updates the plugin's MCP config file. Raj's own part in this is completing the authentication.